**Modeling indirect speech for a research assistant**

To get paraphrase with clearly marked quotes from Claude Fable 5.1, show it an answer written in reworded indirect speech, where just one brief phrase appears in quotation marks. Any stand-in tool line in that sample, such as `[web_search: ...]`, should carry the name of your actual tool. Claude Fable 5.1 then treats the line as templated tool output instead of text to reproduce. The sample sits in the system prompt in this structure:

```text
<example>
<user>the request</user>
<response>tool lines, then the reworded answer</response>
<rationale>why the answer is correct</rationale>
</example>
```